**Questions and answers: the orchestrator's duties in the Claude Code Migration Kit's translation step**

*Which models do the agents use?*
The kickoff prompt (`prompts/04-translation-kickoff.md`) has two model placeholders, `[implementer model]` and `[reviewer model]`, filled from the Model plan signed off at the feasibility gate. Claude names the model on each agent call. Fixers take the implementer model unless the Model plan specifies another.

*What if a call just uses the session default?*
That is a deviation, and Claude must log it.

*What else gets customised in the prompt?*
The batch size, shown as `[100]`, and the greppable markers, shown as `[TODO(port)]` and covering TODO/PERF/BUG per rulebook §3. The word "file" is replaced when the queue emits modules or units.

*How does Claude know that work is advancing?*
The prompt sets a progress invariant: the translated-file count on disk has to grow from one poll to the next. Three minutes without growth marks a worker as failed.

*Who deals with a stalled worker?*
The orchestrating Claude does. It recovers the output from the journal or disk and reports the stall, without relying on the human to spot it.

*Where is spending recorded?*
Claude adds a single timestamped line for the step to `migration/cost-log.tsv`. A new file gets the tab-separated columns `step`, `timestamp`, `wall_clock_min`, `tokens`, `subagents` and `model`. Values are written bare, with no `key=` prefixes, and `unknown` stands in for anything unavailable. The step number and values vary, but the format does not:

```
3	2026-06-11T14:02Z	21	2035336	35	claude-sonnet-4-6
```